The verification warning in Step 5 of the clinical-trial-protocol skill (anthropics/healthcare) applies when concatenation of the protocol sections succeeds but the check of the combined file finds problems. The instructions tell Claude to say that the file was created but may be incomplete, to ask for a manual check of all 12 sections, and to list the issues:

```
Warning: Protocol concatenation completed but verification found issues.

The file waypoints/protocol_complete.md was created but may be incomplete.
Please manually verify that all 12 sections are present.

Issues detected: [list issues]
```